**We're on Claude for Enterprise. How is CLAUDE.md billed across the requests in a Claude Code session?**

Claude Code applies Anthropic's prompt caching to `CLAUDE.md`, the project instruction file it loads at session start. For Claude for Enterprise customers, the first request in a session pays the full input-token price for the file. Later requests that come within roughly five minutes of each other hit the cache and are billed at the much lower cache-read rate.

One thing to watch: the cache is content-addressed, meaning it depends on the file's contents. Any change to `CLAUDE.md` invalidates the cache, and the next request pays full price again.